**Q: Our cleanup script has always read `id` from the response after deleting a Managed Agents session. A colleague flagged it in review. What's wrong with that?**

Your colleague is right: `id` is deprecated on that object. When you call the Claude API's beta Delete Session endpoint (`DELETE /v1/sessions/{session_id}`), the result is a `BetaManagedAgentsDeletedSession`, and the field to read for the deleted session's ID is `session_id`. In the sample response both fields appear with the same value:

```json
{
  "id": "sesn_011CZkZAtmR3yMPDzynEDxu7",
  "session_id": "sesn_011CZkZAtmR3yMPDzynEDxu7",
  "type": "session_deleted"
}
```

Change the script to pick up `session_id` and stop depending on `id`.